**Decision guide: Cowork usage tags for your organization**

Four questions help an admin decide whether and how to adopt Cowork usage tags, which Anthropic announced as a beta in the Claude changelog on December 8, 2026. The announcement was directed at IT and admins.

**Does your organization run Claude Desktop on a third-party cloud?**
That is the condition the beta was announced for. If the answer is yes, the feature applies to your deployment.

**Do you want usage split by something that describes a project?**
Usage tags are labels that people fill in on their Cowork projects, and admins can break usage down by them. Client is the example Anthropic offers. An organization whose people keep Cowork projects for several clients could define a client tag and then see usage client by client. To get started, an admin uses the `usageTags` key in the Claude Desktop configuration to define the tags.

**Should people choose from values that you prepare?**
Admins can supply a list of values to pick from. For a client tag, that list could hold the names of the organization's clients, and a person filling in the tag would select one of them.

**Must a tag be filled in up front?**
An admin can require a tag before someone creates a Cowork project. Applied to the client example, a person would need to give the client value before the project is created.

Keep in mind while deciding that usage tags carry beta status.